Prompt-displayed token budgets are a harness technique: the application tells the model how many tokens the task has and how many remain. How large that number is affects how much Claude Fable 5.2 spends. Anthropic tested coding tasks at `high` and `xhigh` effort and saw cost go down, with equivalent performance, after a large budget was taken out. Run your own tasks without the budget text and compare. The result applies only to text placed in the prompt. The API's task budgets are a separate beta feature that these tests did not examine.